**Raw HTTP call with my OAuth token returns 401. Do the SDKs send something extra?**

They do. When Anthropic's Python and TypeScript SDKs authenticate with an OAuth or federation token, they add the header `anthropic-beta: oauth-2025-04-20`. A hand-written request doesn't have it unless you put it there.

The documented curl example for the Claude API calls `/v1/messages` with an OAuth token in `Authorization: Bearer` and includes no OAuth beta header, so the header isn't part of the standard recipe. It is worth trying, though, when a raw call answers 401. In curl, add this line next to your other headers and resend:

```sh
-H "anthropic-beta: oauth-2025-04-20"
```

In another HTTP client, set the same header name and value on the request.